Claude Cowork tasks begin with four setup steps. First, open Claude. Second, choose where the context for the task lives: in the desktop app this is a folder on your computer, and otherwise it is a project. Third, turn on any connectors that hold context relevant to the task. Fourth, write the prompt that describes the work you are delegating.